**Walkthrough: a classroom arithmetic tool in TypeScript without Zod**

A tutoring app written in TypeScript wants Claude to add numbers through a tool, and the project does not use Zod. The tool runner, a beta feature of the Anthropic TypeScript SDK that executes tools and manages the exchange with Claude, supports this through `betaTool()`, which takes a JSON Schema. The recommended helper is `betaZodTool()`, which combines typed definitions with Zod validation but needs Zod 3.25.0 or higher.

```typescript
import Anthropic from "@anthropic-ai/sdk";
import { betaTool } from "@anthropic-ai/sdk/helpers/beta/json-schema";

const client = new Anthropic();

const calculateSumTool = betaTool({
  name: "calculate_sum",
  description: "Add two numbers together",
  inputSchema: {
    type: "object",
    properties: { a: { type: "number" }, b: { type: "number" } },
    required: ["a", "b"]
  },
  run: async (input) => String(input.a + input.b)
});

const finalMessage = await client.beta.messages.toolRunner({
  model: "claude-opus-5-6",
  max_tokens: 1024,
  tools: [calculateSumTool],
  messages: [{ role: "user", content: "What's 48 + 76?" }]
});

for (const block of finalMessage.content) {
  if (block.type === "text") {
    console.log(block.text);
  }
}
```

Start with the imports. The client comes from `@anthropic-ai/sdk`, while the helper lives under `@anthropic-ai/sdk/helpers/beta/json-schema`. The Zod helper has its own path, `@anthropic-ai/sdk/helpers/beta/zod`, and is paired with `import { z } from "zod"`.

Next, look at `run`. The sum is wrapped in `String(...)` because numbers must be returned as strings. An object would be serialized with `JSON.stringify`. Nothing checks at runtime that `a` and `b` really are numbers, so add that test inside `run` if the app depends on it.

Finally, awaiting `toolRunner` yields the final message. The loop walks `finalMessage.content` and prints `block.text` only for blocks whose `type` is `"text"`.